**Do pauses in a workflow help people check Claude's work?**

Early signs point to yes, though the support is only directional. Adding pauses to a workflow appeared to increase discernment, which is how well people judge the accuracy and relevance of what an AI produces. That observation came from trials at a few enterprises and was published on 2026-09-10 in "How people check Claude's work," an Anthropic Education Report. What those enterprises tried was discernment-nudge, an Anthropic skill that has Claude offer validation nudges when it detects a complex task.